Net-new companies and accounts already held in Common Room come with different fields and different filter sets, so Claude is told never to treat one kind as the other when prospecting. This rule, marked as critical, opens the Common Room Prospector usage guide in the prospect skill of the partner-built Common Room plugin (GitHub repository anthropics/knowledge-work-plugins). The net-new kind is the object type named `ProspectorCompany`, and the existing kind is the object type named `Organization`.